**Repeating a word on purpose**

Varying word choice works against instructions written for Claude. If step 1 of an Agent Skill on Claude Platform says "API endpoint," later steps should say it too rather than switching to "URL," "API route" or "path." The same goes for "field" in place of "box," "element" or "control," and for "extract" in place of "pull," "get" or "retrieve." Sticking with one choice helps Claude parse the Skill and follow it. Skill authors call this practice using consistent terminology.